**Q: I assumed each web search hit from Claude would have a readable snippet and a date. My first hit has gibberish and a null. Normal?**

What you see matches Anthropic's streaming example for Claude Opus 5.6. In a Messages API stream, each item in the `content` array of a `web_search_tool_result` block has the type `web_search_result` plus four fields: `title`, `url`, `encrypted_content` and `page_age`. The example's first hit, with the long string shortened, is:

```json
{"type":"web_search_result","title":"Weather in New York City in May 2025 (New York) - detailed Weather Forecast for a month","url":"https://world-weather.info/forecast/usa/new_york/may-2025/","encrypted_content":"Ev0DCioIAxgCIiQ3NmU4ZmI4OC1k...","page_age":null}
```

The gibberish is `encrypted_content`, which is an encoded string here rather than readable text. The `null` is `page_age`, so your code should accept that value. The `title` and `url` are readable.